**Cloud detection at sign-in in Claude for Outlook**

At sign-in, Claude for Outlook looks at the authority host reported by Outlook and can recognize from it a GCC High or 21Vianet tenant. Those tenants can therefore deploy without stating their cloud, although DoD tenants cannot. Some compliance programs require that endpoints be fixed in the manifest under review and not worked out at runtime; under such a requirement, stating the cloud explicitly is the recommended choice. The parameter for doing so is `graph_cloud`, set to `us-gov-high` for GCC High or `china` for 21Vianet.